**Our team's Threads numbers shifted this month and my manager keeps asking why. She also wants to know what's actually working. Does the Automations.app plugin for Claude have something for that?**

The skill that fits is `threads-account-audit`, one of six in the Threads Insights - Automations.app plugin in the Claude marketplace. It reviews a Threads account's organic analytics, and it is meant for the two questions your manager is raising: what is working, and why overall performance changed. Two limits are part of its description. The account under review has to be an authorized one, and the analytics that the skill reviews are the organic ones.